**Q: Total beginner here. I haven't sent Claude a single request through Bedrock yet. Which part of the Claude Academy Bedrock course gets me going with the basics?**

Start with "Working with the API", the first module after the introduction in the Claude Academy course "Claude with Amazon Bedrock". Its eight lessons run in this order:

- Accessing the API
- Making a request
- Multi-Turn conversations
- System prompts
- Temperature
- Streaming
- Controlling model output
- Structured data

The first two lessons address your immediate goal of getting access and sending a request. The later ones deal with longer conversations, streamed responses and shaping what comes back. A quiz on working with the API finishes the module.